A session started with `claude -p` or through an SDK invocation stopped appearing among the sessions that Claude Code offers in its picker as of April 1, 2026. The absence was a deliberate change in version 2.1.90, which removed both kinds of sessions from the list displayed by the `--resume` picker.